**A subagent's server can block the whole session**

The lead agent declares no MCP servers, yet creating its session in a `limited` environment returns a 400 error. In Claude Managed Agents (beta), the cause can sit in a listed agent. The host check covers the lead plus each entry of `subagents.predefined_agents` and `workflows.predefined_agents` (lists of the `multiagent_20261001` type, not offered on Amazon Bedrock), and one unlisted MCP host is enough to fail it. Either add that host to `allowed_hosts`, or turn the check off by setting `allow_mcp_servers` to `true` in the environment's networking.